A wildcard catches the eye of a developer supporting a Claude-based podcast show-notes tool. The customer's transcripts role trusts any Anthropic role named `anthropic-storage-broker-*`, and the developer wonders whether all of them can wipe stored transcripts.

Only one can. In the Enterprise Frontier Safeguards (EFS) CloudFormation template for a customer-held Amazon S3 bucket, listing versions (`s3:ListBucketVersions`) and permanently deleting versions (`s3:DeleteObjectVersion`) across `transcripts/*` go to sessions whose source identity, the label for a session's purpose, is `anthropic-efs-transcripts-removal`. A deny statement in the trust policy narrows who may use that label:

```yaml
- Sid: OnlyNamedRolesMayRemove
  Effect: Deny
  Principal: {"AWS": "*"}
  Action: sts:AssumeRole
  Condition:
    ArnNotEquals:
      aws:PrincipalArn: ["arn:aws:iam::804820989669:role/anthropic-storage-broker-transcripts"]
    StringEquals:
      sts:SourceIdentity: anthropic-efs-transcripts-removal
```

Any principal other than `anthropic-storage-broker-transcripts` is refused when it tries to assume the role with the removal identity.